`system`, the parameter that holds the system prompt, takes a different form in each prompt caching pattern of the Claude API TypeScript SDK. The automatic pattern passes it as a plain string and puts `cache_control` at the top level of the request. The manual pattern passes it as an array of `{ type: "text", text, cache_control }` blocks.

```typescript
// Automatic pattern
cache_control: { type: "ephemeral" },
system: "You are an expert on this large document...",

// Manual pattern
system: [
  {
    type: "text",
    text: "You are an expert on this large document...",
    cache_control: { type: "ephemeral" },
  },
],
```